The iubenda plugin listing in the Claude marketplace states that, when the plugin is in use, Claude asks before anything final or permanent. It gives two examples of such actions: finalizing a policy and deleting a site. The plugin, whose full title is "iubenda: Privacy policy & cookie banner", includes a tool named `delete_site` among its five delete tools. No particular Claude model version is named in the listing's statement.